The Service accounts page in the Claude Console, at `platform.claude.com/keys/service-accounts`, is where an organization admin creates a new service account on Claude Platform. A service account is the identity that a service account key acts as. The admin has a second task as well: adding the new service account to the workspace. Both tasks come up when a legacy workspace key, which acts as no one, is being replaced with a service account key and a new service account is needed.